# Questions and answers: how Cowork events identify the app, the machine, and the user

Cowork monitoring, available on Team and Enterprise plans, exports OpenTelemetry (OTel) events. Resource attributes are the fields attached to those events that describe where they came from.

**Does Cowork export these events automatically?**
No. Export happens only after an admin configures the OTLP endpoint, the URL of the organization's OpenTelemetry collector, in **Organization settings > Data and privacy**.

**Which attribute marks an event as coming from Cowork?**
All Cowork events have `service.name` set to `cowork`.

**Where is the app version recorded?**
The Claude app version is the value of `service.version`.

**What do events say about the host?**
Four resource attributes describe it. `host.arch` gives the architecture, such as `arm64`. `os.type` gives the operating system type, such as `darwin`, and `os.version` gives its version string. `process.owner` contains the operating-system login name.

**How is the user identified on a first-party deployment?**
Event attributes include `user.email`. An admin who is concerned about that should configure the telemetry backend to filter or redact the attribute.

**How is the user identified on a third-party deployment?**
The `user.email` attribute is absent. The export uses `enduser.id`, a resource attribute that holds the signed-in user's identity, and the `endUserAttribution` setting controls it.

**Can one query on `enduser.id` cover both deployment types?**
It cannot, because `enduser.id` exists on third-party deployments only. A query for first-party events uses `user.email`, provided that the backend has not filtered or redacted it.